Olivia, workspace administrator at a marketing firm, had earlier stopped staff from asking for a certain analytics connector. She now approves it by script and gets a server error, although the connector turns out to be enabled.

The Admin API's Approve Connector Request endpoint (`POST /v1/organizations/connector_requests/{directory_connector_id}/approve`) works in steps that each take effect on their own. HTTP 503 with error code `block_not_removed` means the connector was enabled and the Connector Request was approved, but its Connector Request Block could not be removed. That block is the setting that prevents members from asking for the connector.

Olivia finishes the operation in either of two ways: she repeats the same request, or she deletes the block. The endpoint is part of the beta Connectors API (`anthropic-beta: ce-connectors-2026-09-16`), for Claude Enterprise organizations only and unavailable with HIPAA readiness enabled.